A contractor who already knows Zoom's native Meeting SDK documentation is brought onto an Unreal project. He is tempted to write his calls from memory of the native docs, passing the same arguments and expecting the same results. The Unreal join/start pattern in the Meeting SDK skill of the partner-built Zoom plugin for Claude (anthropics/knowledge-work-plugins) has a guardrail for this case: "For modified wrapper methods, verify input/output differences from native docs."

The condition matters. The check concerns methods that the Unreal wrapper has modified, where what goes in or what comes out may not match the native description. For each such method, the contractor compares the wrapper's inputs and outputs with those in the native documentation and writes his call against what he has verified, rather than assuming the two are identical.